The memos that Priya gets from Anthropic's pre-built Finance plugin in Claude are sensible, but they look nothing like what her controller expects. She reformats each one by hand and wonders whether she picked the wrong tool.

She picked the right tool and hasn't customized it yet. A plugin packages a role's skills and connectors, and the skills in Anthropic's pre-built plugins are generic templates out of the box. Customizing the plugin rewrites those skills with her team's tools, standards, and reference material, so the same skills produce work that matches how the team does it. Priya opens her plugins, selects Finance, and chooses Edit with Claude from its menu.

Her colleague who schedules warehouse maintenance has a different problem, since no pre-built plugin he finds covers his workflow. In that case, the route is to build a plugin from scratch.